**What's inside `slack_grid_channel` under `sources`?**

It contains one read-only attribute named `slack`. In the Anthropic Terraform provider's `anthropic_beta_claude_tag_slack_channels` data source, `items.sources` records which settings level each channel setting comes from, and `slack_grid_channel` is one of the members that represent those levels. It has the same form under `items.sources.environment_id`, `items.sources.guest_policy` and the entries of `items.sources.instructions`. The schema describes its `slack` attribute as "Slack's own identifiers for the channel under that other workspace." A full path therefore looks like `items.sources.environment_id.slack_grid_channel.slack`. The provider is beta pre-release software, and breaking changes may require updates to a configuration.